**`chat:sendNow` in Claude Code**

`chat:sendNow` sends queued messages, and the current draft with them, right away. When nothing is running, it submits the draft, and in shell mode it only queues the command. This `Chat` context action requires Claude Code v2.1.275 or later and has two default shortcuts, Ctrl+Enter and Ctrl+X Ctrl+S. Terminals that don't report extended keys deliver `Ctrl+Enter` as plain `Enter`, so `Ctrl+X Ctrl+S` is the binding that works in any terminal.